**After a cluster drops `v1alpha1` of Agent Sandbox**

A cluster upgrade that stops serving Kubernetes Agent Sandbox `v1alpha1` is not noticed by a running `cma-dispatcher` that selected that version: the operator has to restart it. Version detection for the CMA dispatcher happens once, when the process starts. At that moment it prefers `v1beta1` if `sandboxes` and `sandboxtemplates` both exist there, accepts `v1alpha1` if both exist at that version, and refuses to start otherwise. This detection is what `-api-version auto` turns on, alongside a required `-claim-mode`.